Amara, a data scientist, extracts structured records from thousands of product reviews and wants to cache each parsed response on disk with Python's `pickle`. Until now she has copied the fields into plain dictionaries first, and her logs show an odd class name, `ParsedMessage[TypeVar]`.

Version 2.17.0 (2026-12-03) of the Anthropic Python SDK removed the need for that copy. In that release `parse()`, the tool runner and message threads began returning `ParsedMessage` or `ParsedBetaMessage` itself, as `stream()` does, instead of a generated subclass named `ParsedMessage[TypeVar]`. The same held for `ParsedTextBlock` and `ParsedBetaTextBlock`.

As a result, these messages can be pickled, so Amara can store them directly. `repr()` also no longer shows `[TypeVar]`, so any snapshot test of hers that contains the old class name needs updating.